Same system prompt, same model, same tool list: holding these steady for the whole session is how an agent on the Claude API keeps its cached prefix usable over a long run. A harness that rewrites the system prompt between turns, moves the session to another model, or drops or adds a tool invalidates the cache with any one of those changes. These constraints come from prompt caching.